**Scope of change in an eval hill-climb**

The scope of change is the part of a Claude-powered app that may be edited during a hill-climb, the loop of running a fixed eval, changing something and running it again. In the `/claude-api hillclimb` workflow it is agreed with the user before the loop starts. The candidates are the system prompt, a specific skill or instruction file the agent reads, tool descriptions, model choice or API parameters (`effort`, `thinking`, `max_tokens`), and the agent loop or harness code itself. The user can also open all of them, allowing whatever moves the target.